The colleague test is a way to find what a Claude prompt is missing. A developer imagines handing the prompt to a coworker who has never seen the app and who must do the task from the prompt alone. If that person would be confused, Claude will be confused too. Each question the imagined coworker asks gets an answer in the prompt, placed where it belongs: under context, output format, or constraints. The method suits apps on Claude Platform that send replies to users unchecked.